**What to remove from a hand-written retry after a Claude refusal**

*My original request has `speed: "fast"` and a `fallbacks` value. Do those stay when I retry myself and redeem the credit?*

`fallbacks` has to come out whenever the retry sends a credit token, the token that redeems fallback credit. `speed: "fast"` depends on your access: keep it only if you have fast mode on the fallback model, and delete it otherwise. Beyond those, be conservative with edits. A retry that redeems a credit is matched against the refused request, and Claude Platform has rules for which fields must match. Change only what those rules allow.